**Adding to the `direct_api` set**

`direct_api` is an nftables set in the egress rule for Claude Code self-hosted runners on a Linux VM behind the self-hosted Agent Proxy (public beta). Addresses in it are reachable on TCP 443. To reopen direct Anthropic API access, add a hosts entry for `api.anthropic.com`, then add the API's IPv4 inbound range:

```bash
sudo nft add element inet claude_runner direct_api '{ <api-range> }'
```

This lasts only until a reload or reboot. For runners that register directly, put `elements = { <api-range> }` in the set inside `/etc/claude-runner-egress.nft`.